**`completed` with `warn` is ambiguous**

`content_scan` on a plugin version reports the result of content scanning, an organization setting in claude.ai. When the Claude Enterprise Plugins API shows `status` as `completed` and `assessment` as `warn`, two histories are possible. The scan may have produced a real warning, or it may have failed and been allowed in claude.ai by an organization owner or a member whose custom role can manage **Libraries**. An allowed failure can be reported as `warn` with the failed scan's `reason`. The response has no field that separates the two cases.